Last month, Priya limited Claude's Google Cloud access in Slack to a few REST paths. This week she deleted the identity and added it back so that she could turn off the safeguard against creating credentials, which was refusing a service her team needed. She figures her earlier limits carried over.

They didn't. In Claude Tag's federated agent access, removing a Google Cloud identity and connecting it again produces a new connection with no **Path prefixes** limits. Path prefixes are the list of URL paths that Claude may use on the connection's hosts, and they help keep Claude away from Google's Model Context Protocol (MCP) endpoints, which can share a host with a REST API.

Priya should open the new connection's **Edit connection** dialog and enter the prefixes again, including API versions, such as `/bigquery/v2/` and `/storage/v1/`.